**Q: My agent on our self-hosted Claude Managed Agents server can't look anything up online. Is something broken?**

Probably not. Agents get web access from two tools: `web_search`, which searches the web, and `web_fetch`, which reads pages. Both work through your inference provider, and a self-hosted Claude Managed Agents server ships with both switched off. Until someone enables them, an agent that can't use them is showing the default behavior. To change that, check that your inference provider supports the tools you need. If you use a model gateway, also have its owner confirm that it forwards both tool definitions unchanged to a provider that runs them. Then set `web_tools.enabled` to `true` in the server's settings file and apply the change.